**Pointing the Claude Office add-in at an organization's own cloud**

An organization may want the Claude Office add-in to send its calls to Vertex AI, Bedrock, or an LLM gateway rather than to Anthropic's API. Anthropic publishes tooling for administrators who need to make that change. It is found in the `anthropics/financial-services` repository on GitHub under the heading "Claude for Office — Direct Cloud Setup", and the plugin's name is `claude-for-msft-365-install`.